**Reading 400, 401 and 403 responses in a Linked billing app**

Three Claude API errors say something specific about which credential sent a request. They apply to Linked billing, a feature of Claude Platform OAuth (a Beta Service, subject to change) that lets your app bill a linked customer's Claude organization. Two credentials can do that billing: the customer's own OAuth access token, or your operator service account.

| Response | Credential used | Cause |
| --- | --- | --- |
| `400 invalid_request_error` | Customer's access token | The request names another of your user profiles |
| `401 authentication_error` | Customer's earlier access token | The tokens were refreshed a few minutes ago |
| `403 user_profile_not_billable` | Operator service account alone | It set `bill_to: "user_profile"` for a linked customer while `disable_operator_only_auth` is on |

The 400 is useful as a test. Provoking it deliberately shows that a token cannot be pointed at a different customer.

The 401 is also expected behavior. After a refresh the old access token stops working, though this takes a few minutes, so a test run immediately after the refresh may not show it yet.

The 403 depends on a setting. By default the service account needs no customer token: it names the customer's user profile and sets `bill_to: "user_profile"` in `billing_policy`, and this continues to work after the customer's access token has expired. That default is called operator-only authentication. Once it is disabled, the same request is refused. The customer's status remains **Linked** throughout, so your logs are the place to watch for this error.